An IT administrator reviewing an overnight reporting job notices that it publishes a web page without asking anyone first. She wants to know why that step has no approval.

In the morning-plant-pulse skill of Anthropic's Claude for Manufacturing plugin, publishing the Operations Command Center dashboard is not an approval gate. The page goes to the user's own Claude artifact store, not to M365 or any system of record, and it stays private until the user shares it. For the same reason, the run writes the dashboard's URL to the `## Dashboards` line on the Open work page without a gate. One rule applies to that write: the skill tells Claude never to say the page was saved unless `saved` returned ok in that same run.